Whether co-browsing is working can be judged on five measures, per the Zoom plugin's Zoom Cobrowse customer support guide in anthropics/knowledge-work-plugins: how long sessions last on average, how often issues get resolved, customer satisfaction (CSAT), time saved compared with phone support, and conversion rate, meaning form completion. In its example, each session's figures, such as duration, resolution and annotations used, are gathered into a `metrics` object and sent under the event name `cobrowse_session_completed`.

```javascript
analytics.track('cobrowse_session_completed', metrics);
```